# Where to look in the Sentry autofix quickstart: a decision guide

The Sentry autofix quickstart pairs Claude Managed Agents with Sentry so that a new error leads to a pull request. Each situation below points to a file, route or console.

**You need setup steps or debugging help.** Read `CLAUDE.md` for the full walkthrough, the debugging table and extensions. To begin the guided setup, run `start.sh`, which first installs or updates the Claude Code Sentry plugin. Project-scope enablement of that plugin is recorded in `.claude/settings.json`.

**You want to see what the host has been working on.** Request `GET /`, which shows each fix this process has started together with the agent's summary. The route has no auth, which is why the server's default is to bind loopback.

**A session fails with `mcp_authentication_failed_error`.** When the token refresh has stopped working, sign in again:

```bash
npm run sentry-login
```

`src/sentry-login.ts` goes through MCP OAuth (discovery, dynamic registration, PKCE), writes an `mcp_oauth` credential to the vault, and then probes it for validity. Signing in again doesn't help with an organization that rejects user-bound OAuth tokens.

**`ant apply` has just published a new agent version.** Go to the Managed Agents Console. The README says to verify that the five Sentry MCP tools are still enabled on **always allow** and that the others are still disabled.

**You are reading session or pull request logic.** `src/fixer.ts` has the one-session-per-issue code, the event loop, the `open_pull_request` handler and the startup checks. For the branch protection check and pull request creation, open `src/github.ts`.